Enterprise Frontier Safeguards (EFS) placement on Claude Platform follows one rule for a company that has, or needs, a Business Associate Agreement (BAA) and lacks Legacy Zero Data Retention (ZDR). The beta feature runs in an organization where no workspace contains protected health information (PHI). Any workload that does involve PHI runs elsewhere, in a separate organization that has HIPAA readiness turned on.